Two attempts to remove a large Claude project at a language-translation bureau left the developer puzzled: some work threads had vanished after an earlier request, and the latest request was refused outright. She wants to know what state the project is in.

For a project in the new projects experience, the Claude Compliance API's `DELETE /v1/compliance/apps/projects/{project_id}` returns a 409 saying the project "has sessions attached to it that this API cannot delete." Three conditions can trigger it:

- The project holds a session this endpoint cannot delete, such as a thread connected to the owner's computer or a thread session that another user owns or started.
- A chat is connected to the owner's computer.
- The project has more than 5,000 sessions.

The refused request deleted nothing. Sessions removed by an earlier request for the same project remain deleted.